**Q: I don't know ahead of time how many workers my task needs. Can Claude start helper agents itself while it runs?**

Yes, with the async subagents (dynamic spawn) pattern from the Claude Cookbook's async multi-agent orchestration recipe, written with the Anthropic Python SDK and `asyncio`. Instead of launching a fixed team, you start only a lead agent and give it three custom tools that you define and handle in your own code:

- `create_subagents` spawns helpers that run in the background.
- `get_status` reports the state of every helper.
- `kill_subagents` cancels helpers that are no longer needed.

The lead also has the recipe's two messaging tools, `send_message` and `wait_for_message`. The path has four steps: spawn the helpers, check their status, collect their reports through `wait_for_message` (which blocks until another agent sends a message), and then kill them.